**Q: Is there a way to pull one employee's Claude chats and files for a given date range using code? We're on Enterprise.**

Yes, that is what the Compliance API does, and it is included in the Claude Enterprise plan as one of its security features. It gives programmatic access to Claude usage data, including activity logs, chat histories, and file content. It supports filtering by user and by time range, so you can narrow results to a single person over a specific period. Don't confuse it with the Analytics API, which also comes with Enterprise but provides aggregated engagement and adoption metrics for the organization.